**Q: How can I check in advance whether a message thread will take late results from my async tools? Is there a flag on the response?**

You can't learn it ahead of time. Message threads, the Messages API beta that keeps a conversation on the server so you send only new messages, don't all accept late results (outputs of async tool calls sent on a later request). Some refuse them entirely, and the one sign is a 404 error with code `thread_not_found` on the continue request that carries the result. That error doesn't give its reason, so it looks the same as an expired thread. There is also no API to list or read a message thread. Send the result, catch the 404, and replay from your own history.